Every nightly run of a spreadsheet-analysis agent plays three simple question-and-answer turns against `claude-opus-5-5` and passes. Real users, whose long sessions get summarized and resumed, still see 400 errors about thinking blocks.

Those errors come from the prefix check in preserved thinking: the Claude API treats a thinking block as invalid when content before it has changed. Plain turns never reach the code that makes such changes, so the nightly sessions need to compact, add tools late, change instructions, switch models, or resume.

Run those real sessions with the beta header `anthropic-beta: thinking-binding-controls-2026-08-01` and the following setting on every request:

```json
{
  "thinking": {
    "type": "adaptive",
    "block_binding": {
      "prefix_mismatch_behavior": "error"
    }
  }
}
```

With `"error"`, a change that the agent's code makes in those sessions returns the 400 "bound to a different conversation" error, which fails the build.